Before sharing a contract-summary skill with his team, Kofi typed three prompts, saw it activate each time, and still felt that this proved little. He wants firmer evidence that the final wording works.

For an Agent Skill, the more rigorous final test of an optimized `description` is to write 5-10 fresh queries and run them through the trigger eval script. That script sends each query to the agent several times (3 is a reasonable start) and computes the trigger rate, the fraction of runs in which the skill was invoked. The fresh set should mix should-trigger prompts, where the skill ought to load, with should-not-trigger prompts, where it ought to stay out. Kofi writes eight new queries, labels each with `should_trigger` set to `true` or `false`, and passes the file to the script. A threshold of 0.5 is a reasonable default for judging each rate.